# Troubleshooting: failed turns, stalled streams and missing models in Claude Code

**A turn fails with a 429 although the usage limit is not reached.**
This is a transient server rate-limit error. Claude Code 2.1.199 (July 2, 2026) started retrying these errors automatically with backoff instead of failing the turn. The change applied to subscribers and covered only 429s unrelated to the user's usage limit. Check `claude --version` and update if it shows an earlier release.

**More than 15 retries are needed.**
`CLAUDE_CODE_MAX_RETRIES` carried a cap of 15. In 2.1.199, `CLAUDE_CODE_RETRY_WATCHDOG` was changed to lift that cap. It also raised the default retry count to 300 for non-capacity transient errors.

**A response goes silent, then aborts and is retried.**
The likely cause is the streaming idle watchdog. Version 2.1.196 (June 29, 2026) enabled it by default for all providers. It aborted and retried a response stream that had produced no events for 5 minutes. To turn it off, set its variable to zero before starting Claude Code:

```bash
export CLAUDE_ENABLE_STREAM_WATCHDOG=0
claude
```

This variable and `CLAUDE_CODE_RETRY_WATCHDOG` share a word but do different jobs: the first switches the idle-stream check, and the second changes retry counts.

**An upstream provider behind the gateway answers that a model was not found.**
Version 2.1.198 (July 1, 2026) made model-not-found responses advance the gateway's failover chain. That release also added Claude Platform on AWS, identified as `anthropicAws`, as an upstream provider for the gateway.